A game studio's tooling lead keeps a spreadsheet of who changed teams and who left, then applies each change to the studio's Anthropic organization one person at a time. She wants her Python offboarding job to do it instead.

Member management belongs to the Admin API, which the Python SDK exposes under `client.beta.organization` in releases from August 26, 2026 on. One call changes a member's role and another removes the member:

```python
client.beta.organization.users.update("user_...", role="developer")
client.beta.organization.users.remove("user_...")
```

Both take the member's user ID as the first argument. Her job can find that ID by iterating `client.beta.organization.users.list()` and comparing each user's `email` with the spreadsheet. An artist who moves into engineering gets `update` with `role="developer"`, and a contractor whose work has ended gets `remove`. The default client picks up an Admin API key (`sk-ant-admin...`) from the `ANTHROPIC_API_KEY` environment variable.